A data-platform rep has two meetings at the same company, one with its technology chief and one with its finance chief, and suspects a single opening question won't suit both.

The Sales/BD (business development) template in the S&P Global plugin's tear-sheet skill agrees: a rep meeting a CTO needs a different opener than one meeting a CFO. It tells Claude to tag each conversation starter, a suggested opening question, with a suggested persona such as (CTO), (CFO), (CDO), (Head of Data), (VP Engineering) or (Head of Procurement). One example is tagged *(CTO/CDO)* and asks about an AI initiative; another is tagged *(CFO/COO)* and asks about a margin expansion target.

There is one condition. If the user specified whom they are meeting, starters are generated for that persona only, so naming just the CFO yields no CTO openers.